An operations engineer at a hospital training center is writing a nightly Node.js job. He has an account ID, a client ID and a client secret from Zoom, and he needs to trade them for something his job can use to make calls.

The `getZoomClient(accountId, clientId, clientSecret)` example in the API Architecture reference of the Zoom Plugin, a partner-built Claude plugin in Anthropic's knowledge-work-plugins repository, shows the exchange. It base64-encodes `clientId:clientSecret` for an `Authorization: Basic` header and POSTs a form-encoded body to `https://zoom.us/oauth/token`:

```javascript
const credentials = Buffer.from(`${clientId}:${clientSecret}`).toString('base64');

const tokenRes = await fetch('https://zoom.us/oauth/token', {
  method: 'POST',
  headers: {
    'Authorization': `Basic ${credentials}`,
    'Content-Type': 'application/x-www-form-urlencoded'
  },
  body: `grant_type=account_credentials&account_id=${accountId}`
});
```

The grant type is `account_credentials`, and the account ID travels in the body. The JSON response carries the `access_token` used for later requests.